**Q: I upgraded an old TypeScript app past 0.6.0 of `@anthropic-ai/bedrock-sdk`, and now `AnthropicBedrock.Completion` and my subpath imports are broken. What happened?**

Version 0.7.0 (2024-01-31) restructured Anthropic's TypeScript Bedrock SDK to rely on the main `@anthropic-ai/sdk` package instead of duplicating everything. That broke all subpath imports, such as `@anthropic-ai/bedrock-sdk/resources/completions`. It also stopped exporting types through the default import, which affects names like `AnthropicBedrock.Completion`, `AnthropicBedrock.APIError` and `AnthropicBedrock.HUMAN_PROMPT`.

To fix those imports, replace `@anthropic-ai/bedrock-sdk` with `@anthropic-ai/sdk`:

```diff
- import AnthropicBedrock from '@anthropic-ai/bedrock-sdk';
+ import Anthropic from '@anthropic-ai/sdk';

- type Completion = AnthropicBedrock.Completion;
+ type Completion = Anthropic.Completion;
```